A normal Zoom meeting embed should be built on Zoom's Meeting SDK, and choosing the Video SDK for that job is a common mistake. For example, a developer placing an actual Zoom meeting inside a web or mobile app would be directed to the Meeting SDK. This warning is the view of `/build-zoom-meeting-app`, a skill in the Zoom plugin for Claude (anthropics/knowledge-work-plugins) that also covers Meeting SDK versus Video SDK boundary decisions.